**So history.md in a product-legal matter folder is a running log, newest first, and old entries don't get rewritten. Have I got that right?**

You have. The matter-workspace skill in Anthropic's claude-for-legal product-legal plugin defines each matter's `history.md` as an append-only event log with the most recent entry at the top. A new matter's log is seeded from this template:

```markdown
# History: [Client] — [short description]

Append-only event log. Most recent at top.

---

## [YYYY-MM-DD] — Matter opened

Intake completed. Slug: `[slug]`. Status: active.
```

After that line, the opening entry has room for any initial context worth preserving beyond matter.md. The template's example is "Opened in response to inbound MSA draft from [counterparty]."